**Add key, then Verify: registering an Azure key in the Claude Console**

**Add key** and **Verify** are the two controls under **Encryption keys** that bring an Azure Key Vault key into Claude Platform as a customer-managed encryption key (CMEK). **Add key** asks for a **Display name** and the choice of **Azure Key Vault**. After **Continue**, you enter the key details and click **Add**. **Verify**, beside the key in the list, then runs a check. It reports **Connected** when the check passes and **Connection failed** when it doesn't.